**Reading a 403 when removing a Slack channel from Claude Tag**

When a request to remove a Slack channel from Claude Tag fails with HTTP 403, look at `error.details.error_code` in the body. Its value can be `organization_level_scoped_api_key_required`, `compliance_configuration_restricted`, `claude_tag_writes_not_enabled` or `api_key_scope_missing`. These codes exist alongside the general HTTP errors of the Claude API, and they are listed for the beta Remove Slack Channel endpoint, `DELETE /v1/organizations/claude_tag/slack_channels/{id}`.